**My recipe model should return a handful of steps, but where does the count go?**

*I'm writing a structured outputs schema with the Claude Ruby SDK. I assumed the size of a list belongs to the array type, so I've been trying to squeeze it inside the `ArrayOf` brackets.*

The count belongs to the field, one level out. `Anthropic::ArrayOf[T]` holds the element type and nothing more, so it does not take `min_items:` or `max_items:`. Those two are keywords on the `required` or `optional` call that declares the field:

```ruby
class Step < Anthropic::BaseModel
  required :instruction, String
end

class Recipe < Anthropic::BaseModel
  required :steps, Anthropic::ArrayOf[Step], min_items: 4, max_items: 8
end
```

Close the brackets after the element type, then add the bounds. By the same pattern, `required :numbers, Anthropic::ArrayOf[FamousNumber], min_items: 3, max_items: 5` asks for three to five `FamousNumber` objects.